You sign in to Claude Desktop with your Claude for Government work account, the sign-in succeeds, and yet there is no model to choose. The person to ask is your organization's owner, who can check your access. The list in question is the model picker, and what appears in it is the set of models your organization has given you.